**Can the agent handle our whole release flow in self-hosted Claude Managed Agents?**

Here's what I had in mind: clone over SSH, pull large assets with Git LFS, push a version tag, then clean up the working branch. Any of that off limits?

**Answer:** All four are unavailable. In self-hosted Claude Managed Agents, agents can't use SSH, can't use Git LFS, can't push tags, and can't delete branches. A repository is attached with its HTTPS URL and an access token, through a `github_repository` resource. From that clone, the agent can read your code and push changes to the branches you allow in `git.allowed_push_refs`. Check your repositories against the Git settings and limits, especially those that rely on Git LFS.